**Why Claude Cowork still asks for approval on write tools set to "Always allow"**

A Claude Enterprise organization can set its organization-wide tool policy to "Always allow," set every custom role grant to "Always allow," and still find members approving write-capable connector tools task by task in Claude Cowork. Changing custom roles won't fix this, because role grants have no power over this extra gate. Per-task approval continues until the organization turns on a Cowork-specific setting that starts in the off position, named Allow "Always allow" for connector tools.